When a museum's audio-guide script writer moved from prototype to launch on Cloud Run, its developer planned to let the live service and the staging copy share one entry granting Claude API access. Shutting off staging at the end of a contractor's engagement would then cut off visitors too.

Workload Identity Federation (WIF) lets Google Cloud workloads trade a Google-signed identity token for a Claude API access token, as permitted by a federation rule. Creating a separate rule for each environment, such as production and staging, means one can be revoked without affecting the others.

Both rules can reference the same federation issuer, `https://accounts.google.com`, which covers every Google Cloud surface. Each gets its own `match` block with an exact `claims.sub`, a `claims.email` and an `audience`. With the Python SDK, each deployment passes its own rule ID as `federation_rule_id` to `WorkloadIdentityCredentials`, for example from the `ANTHROPIC_FEDERATION_RULE_ID` environment variable.